**We work with peering numbers on Zoom. Which Number Management calls cover them, and is there a separate listing for providers?**

They fall under the Cloud Peering Provider Exchange tag of the Zoom Number Management API, which has five operations in the Zoom plugin's reference (`partner-built/zoom-plugin` in `anthropics/knowledge-work-plugins`). Four share the path `/number_management/peering_numbers`: GET lists peering phone numbers (`listPeeringPhoneNumbers`), POST adds them (`addPeeringPhoneNumbers`), PATCH updates them (`updatePeeringPhoneNumbers`) and DELETE removes them (`deletePeeringPhoneNumbers`). The fifth is the provider listing you asked about. A GET on `/number_management/carrier/peering_numbers`, with operation ID `Listpeeringphonenumbersforprovider`, lists peering phone numbers for a provider. Note the extra `carrier` segment in that path.